Marcus looks after the Claude plugins his agency's developers rely on. He cannot reread every Zoom guide each week, so he wants to know which events should send him back to check the transcription guidance.

The Scribe skill in the partner-built Zoom plugin for Claude, which covers Zoom's file/storage transcription service, names its own review triggers. The skill is to be re-reviewed when any of these happens:

- `api-hub/ai-services/methods/endpoints.json` changes.
- The Zoom AI Services docs rename Build/API credentials again.
- The quickstart sample changes its webhook or upload patterns.

The word "again" reflects existing drift, since Zoom's current docs variously say `API key`, `SDK key` and `ZOOM_API_KEY`. Marcus can watch the endpoints file, the credential names in the docs and the quickstart sample, and reopen the skill when one of them moves.